A route entry in Anthropic's MCP tunnel Helm chart (Claude Platform, research preview) pairs a name with the URL of an upstream MCP server, the server that Claude reaches through the tunnel:

```yaml
gateway:
  config:
    routes:
      search: http://search-mcp.internal:8080
```

Claude then reaches that server at `search.<your-tunnel-domain>`. Routes that target in-cluster Services may also require `gateway.config.upstream.allowed_ips` for upstream IP validation, because some managed Kubernetes distributions allocate the Service CIDR outside the standard private ranges.